Seven tools appear on one Claude marketplace listing for searching the business-to-business (B2B) prospect database of Sprouts.ai. Three have "sprouts" in their names: `sprouts_data_intelligence`, `move_to_sprouts` and `sprouts_user_preferences`. Two begin with "query": `query_templates` and `query_refinement`. The remaining two are `search_history` and `icp_analysis`. The listing that names all seven is Sprouts Data Intelligence.